`terraform apply`, run against the setup file for a Google Cloud customer-owned bucket in Enterprise Frontier Safeguards (EFS, in beta), creates Anthropic's grants again if they were removed. These grants give Anthropic its access to the bucket. When you stop using the bucket, halt any pipeline that applies the file before you remove the grants.